A team lead doesn't want edits to `.claude/settings.json` to take hold in the middle of a running Claude Code session, and she wants to know how to get rid of a bad edit for good.

A `ConfigChange` hook, which runs when a configuration file changes during a session, handles the first part. It blocks the settings or skill reload that follows by exiting with code 2, or by returning a top-level decision:

```json
{
  "decision": "block",
  "reason": "Configuration changes to project settings require admin approval"
}
```

Omitting `decision` allows the reload. For `policy_settings` changes, Claude Code ignores the block.

Blocking only skips the reload. To discard a settings change, she has to undo it on disk and then restart each running session.